Effort settings for Claude Fable 5.1, which trade cost for intelligence, were tested at three levels on Chartography, Surge AI's chart-reading benchmark, with the model working alone on Claude Managed Agents. On August 24, 2026, with two runs per setting, it scored 62.5 at `low` and 67.5 at `medium`; six attempts in those runs hit the 15-minute session cap and scored 0. On October 7, 2026, three runs at `high`, its default, scored 82, 79 and 79, a mean of 80.0.